**Is there a default page size when I list a session's resources?**

*Most list APIs I've used hand back 20 or so items unless I ask for more, so I assumed I'd have to loop. Same thing for Managed Agents session resources?*

That assumption doesn't hold here. On the Claude API's beta List Session Resources endpoint (`GET /v1/sessions/{session_id}/resources`), leaving out `limit` returns all of the session's resources.

Set `limit` only when you want smaller pages. It is an optional query parameter, an int32 number, that caps how many resources come back per page. The highest value allowed is 1000. For example, this path asks for at most 50 resources in one page:

```
GET /v1/sessions/{session_id}/resources?limit=50
```